**Annotated Phrases from Zapier's Marketing Leads on Claude Cowork**

Two marketing leaders at Zapier, Joe Stych and Matt Brown, used several compact phrases when Anthropic interviewed them about Claude Cowork, a product in which Claude works with a user's local files and completes tasks autonomously. Each entry gives the phrase, the speaker and the context.

**"Connect one app" to "install a workflow."** Stych, Head of Product Marketing, used this pair to describe how the Cowork plugin and skills architecture was maturing, as Zapier saw it. Installing a workflow, in his description, meant bundling config, skills and actions together, where skills are reusable instructions. Asked about the architecture because Zapier's whole business is building integrations, he said the shift fit well with the company's own thinking about integrations.

**"Knowing which reps to do."** When the interviewer asked whether Cowork changes what being good at the job means, Stych said that it looks different now. His full sentence was: "It's less about doing the reps and more about knowing which reps to do."

**"Know what to point the tools at."** Brown, Senior Manager of Influencer Marketing, answered the same question with a forecast. He expected the winning marketers to be those who know what to point the tools at, and he contrasted them with marketers waiting for an engineer to build it for them. Earlier in the interview, Brown had advised newcomers to bring Cowork the messy, technical problems they had been putting off because those problems felt like they needed an engineer.